**When Claude Code exits as the fullscreen renderer starts**

An interface failure during startup of the fullscreen renderer produces a longer exit message than other unrecoverable interface errors in Claude Code. After `Claude Code exited after an unrecoverable interface error (<error>).`, an added sentence says that the fullscreen renderer was starting and that the next launch will use the classic renderer. Treat that statement as conditional, because the behavior of the following launch varies with the way fullscreen was enabled. The added sentence also names a setting for getting the classic renderer whenever you want it: `CLAUDE_CODE_DISABLE_ALTERNATE_SCREEN=1`.